An application that already consumes `agent.*` and `session.*` events from a Claude Managed Agents (beta) session is reading the right channel for outcome grading too. Once a rubric-graded task has been set with `user.define_outcome`, extra event types show up in `sessions.events.stream` and `sessions.events.list`. One marks the grader beginning an iteration, one is a heartbeat during grading, and one closes the iteration with a result. Their type names are matched in this Python snippet:

```python
OUTCOME_EVENTS = {
    "span.outcome_evaluation_start",
    "span.outcome_evaluation_ongoing",
    "span.outcome_evaluation_end",
}
```